**Q: What comes back from `batches.retrieve()`? Which fields?**

In the Anthropic Python SDK, `client.beta.messages.batches.retrieve()` returns a `BetaMessageBatch` object describing a batch, meaning a group of Messages requests submitted to the Message Batches API for asynchronous processing. The output in the Claude Cookbook tutorial of October 8, 2024 showed nine fields: `id`, `cancel_initiated_at`, `created_at`, `ended_at`, `expires_at`, `processing_status`, `request_counts`, `results_url` and `type`. Claude's individual responses are not among those fields. The tutorial reads them with a separate call, `client.beta.messages.batches.results(batch_id)`, after the batch has ended.

```python
import anthropic

client = anthropic.Anthropic()
batch = client.beta.messages.batches.retrieve("msgbatch_011FAkvqkL8pEskdyS3xdmNW")
print(batch.processing_status, batch.created_at, batch.ended_at, batch.expires_at)
```